Priya maintains a build box that someone once used for interactive Claude Code work. These days the only thing running on it is a nightly script that calls `claude -p` with the `--bare` flag. She noticed that transcripts from months ago still sit under `~/.claude/projects/`, although she expected them to vanish after a month.

The cleanup she expected is Claude Code's retention sweep. It deletes session data such as transcripts, plan files and debug logs once they're older than the `cleanupPeriodDays` setting, which defaults to 30 days. Bare mode is an exception: when you run `claude -p` with `--bare`, Claude Code doesn't run the sweep in that session, so her nightly job never triggers it.

To clear one project's state herself, Priya can run `claude purge` with the project's path (`claude project purge` before v2.1.288). It prints the deletion plan and asks for confirmation first.